**Q: I assumed every event I send to a Claude Managed Agents session first echoes with `processed_at: null`. My spinner clears for messages but sticks forever on tool results. Why?**

The assumption fails for three event types: `user.define_outcome`, `user.custom_tool_result` and `user.tool_result`. They skip the queued phase. The session processes them on receipt and echoes them back with `processed_at`, the finished-processing timestamp, already populated. A UI that expects a `null` sighting followed by a timestamped one never sees that transition for these events, so its pending state never clears. Treat a populated `processed_at` on first sighting as immediately acknowledged.